**Q: Are there headline numbers per skill, or do I have to dig through the per-product objects for everything?**

There are headline numbers. Each row returned by the Claude API's Get Skill Usage endpoint (`GET /v1/organizations/analytics/skills`) has three numeric count fields at its top level: `distinct_user_count`, `enable_count` and `invocation_count`. They sit beside `skill_name`, outside nested objects such as `chat_metrics`. This excerpt of a row uses placeholder values:

```json
{
  "skill_name": "skill_name",
  "distinct_user_count": 0,
  "enable_count": 0,
  "invocation_count": 0
}
```

Be careful when grouping by `rbac_group_id`: a user is attributed to every group they held during each covered UTC day, so grouped rows can sum above organization totals. Access requires a Claude Enterprise plan and a key with the `read:analytics` scope.